Concision is what Claude is asked for when it writes scripts that create or edit Word documents. Long-winded variable names, operations that repeat work without need, and print statements that serve no purpose are all to be left out. These rules form the code style guidelines of the docx skill, which is included in the resume-generator demo of Anthropic's claude-agent-sdk-demos repository on GitHub.